# Change checklist for administrators of a corporate launcher in Claude Desktop on 3P

Use this list when Code sessions in Claude Desktop on 3P start through a corporate launcher, the organization's own program for starting Claude Code.

**Before editing Claude Code managed settings**

- Confirm that the launcher is named with `processWrapper`, or with `CLAUDE_CODE_PROCESS_WRAPPER` in the `env` block.
- Follow the procedure "Add a key to Claude Code managed settings". New managed settings can replace Claude Desktop's policy, the sandbox included.

**Before editing a device's managed profile**

- Keep `claudeCodeProcessWrapperEnabled` in the managed profile. Users can't change that profile, so they can't turn the launcher off.
- Place the key in the same profile as your other app-behavior keys.
- If the profile sets a key that isn't an app-behavior key, also keep the device on its managed profile.

**Before devices update Claude Desktop, where the launcher runs its own copy of Claude Code**

- Read the `Bundled Claude Code version` under the release in the Claude Desktop release notes. Each update can raise the version that Claude Desktop passes.
- Update the launcher's copy first, and let devices update afterwards.
- For a launcher on an SSH host, compare the copy with how far back Claude Desktop accepts:

| Claude Desktop version | Earlier patch releases accepted | Example |
|---|---|---|
| 20.3155.0 to 20.12914.0 | Up to 13 | Passes 2.1.358, accepts 2.1.345 to 2.1.388 |
| From 19.28495.1, before 20.3155.0 | Up to 10, none before 2.1.341 | If it passes 2.1.355, accepts 2.1.345 to 2.1.385 |

A later Claude Desktop version can go back from 13 to 10. These ranges don't apply where `sshHostProgramsPreinstalled` is `true` or the device's configuration comes from the Enterprise Admin Console, because those devices accept only the passed version.